**Q: Zero matches, two matches: what's the rule for memory text edits?**

Change nothing in both cases. The `str_replace` command of the Claude API memory tool (`memory_20250818`) edits a file only when `old_str`, the text to replace, appears verbatim exactly once. Your client-side handler does the counting and tells Claude why it declined.

For no match, the recommended return is:

```text
No replacement was performed, old_str `{old_str}` did not appear verbatim in {path}.
```

For several matches, report the lines where they occur:

```text
No replacement was performed. Multiple occurrences of old_str `{old_str}` in lines: {line_numbers}. Please ensure it is unique
```

Don't fall back to editing the first hit or all hits. These strings are recommendations, and you may reword them if your application needs something different.